When the material to be searched belongs to a specialized field, the embeddings provider Voyage AI offers models aimed at that field. Retrieving source code, or supporting an agentic coding application, calls for `voyage-code-4`. Legal work points to `voyage-law-2`, and tasks related to finance point to `voyage-finance-2`. A developer building semantic search for a Claude application gets these models from Voyage AI, as Anthropic itself does not offer one for producing embeddings (numerical representations of text).